**I assumed any cosign version would do, so I used the old 2.x binary on my laptop. It reports `no signatures found` for an MCP tunnel release (Claude Enterprise). Is the release unsigned?**

Don't conclude that yet, since your cosign version is one of three things to check for this error:

1. cosign must be version 3 or later, which a 2.x binary isn't.
2. The address that you verify must be the public one on `us-docker.pkg.dev`.
3. The digest must match the one in the MCP tunnel releases list.

Upgrade cosign, confirm the other two points, and verify again. If `no signatures found` comes back after all three checks, don't install or run the chart or image, and contact your Anthropic account team.